Live lessons on a chess-coaching site begin on the hour, and the Python backend should have its long teaching prompt ready beforehand. Real traffic uses Claude Opus 5.6 with adaptive thinking and high effort. The Python SDK call below pre-warms the Claude prompt cache: `max_tokens=0` writes the prefix up to `cache_control` without generating a reply.

```python
client.messages.create(
    model="claude-opus-5-6",
    max_tokens=0,
    thinking={"type": "adaptive"},
    output_config={"effort": "high"},
    system=[{
        "type": "text",
        "text": SYSTEM_PROMPT,
        "cache_control": {"type": "ephemeral"},
    }],
    messages=[{"role": "user", "content": "warmup"}],
)
```

The `thinking` and `output_config.effort` values are examples and must equal what real traffic sends. Both settings are rendered into the prompt, so a mismatch can write an entry that the lessons never hit. Traffic using extended thinking (`thinking.type: "enabled"`) cannot be matched, because `max_tokens: 0` rejects that setting.